`logging.level` (`CMA_LOGGING__LEVEL`) names the lowest level that a self-hosted Claude Managed Agents server logs, and it accepts `debug`, `info`, `warn`, or `error`. Its companion, `logging.format` (`CMA_LOGGING__FORMAT`), accepts `text` or `json`. The defaults are `info` and `text`. A settings file that asks for JSON output and logs nothing below `warn` contains these lines:

```yaml
logging:
  format: json
  level: warn
```